**Bug-finding that stays accurate at reduced effort**

Can an automated reviewer run at a lower effort setting and still be trusted? With Claude Opus 5, review accuracy is maintained at lower effort, so a quick check during review can be followed by a deeper one afterward. Effort here is the parameter that governs how much the model thinks. Claude Opus 5 catches genuine bugs at a high rate per pass, and most of the extra items it raises are true problems rather than false alarms.